**The Access Transparency log's checkpoint comes back as text and some endpoints are binary. Do their errors need special parsing, and which ones should I retry?**

One parser is enough. Every transparency log endpoint (beta, Claude Compliance API) wraps errors in the standard Compliance API JSON error envelope, text and binary endpoints included.

- `401` points to a key that is invalid, deactivated or expired.
- `403` means the key is missing the required scope, `read:compliance_activities`.
- `429` means you are rate limited, so honor `retry-after`.
- `503` signals that the log is temporarily unavailable, so retry with backoff.

The rate limit is not separate. These endpoints draw on the Compliance API's limit for each parent organization.